**From a no-thinking workload to an effort level**

A service that never used thinking on its old model should open its Claude Sonnet 5.6 tests at `low`. Other code can open at the default, `medium`. Neither is a final answer: the same level may yield a different amount of thinking here than on other models, so measure quality and cost at several levels with real tasks from your application. The setting to vary is `output_config.effort` (`OutputConfig.Effort` in C# and Go, `outputConfig.effort` in Java and PHP).

```json
{
  "output_config": { "effort": "low" }
}
```